**Pairing session: two developers read a first run**

Ines and Tomas had just finished typing in the Python tutorial client for async tools, a feature of Claude Managed Agents (beta, header `managed-agents-2026-04-01`) that lets a client message an agent while a custom tool is still running. Their agent used `claude-opus-5-6` and had one tool, `deploy`.

**Tomas:** What should I be seeing here?

**Ines:** The agent's messages, and below them one closing line that begins with `Session idle:`. The messages usually cover two things, the draft of the release note and how the deploy turned out.

**Tomas:** I have both, but the deploy outcome is above the draft. We asked for the note while the deploy was running, so I expected the note on top.

**Ines:** Asking during the deploy doesn't fix the order. Look at what stands in for the deploy.

```python
def run_deploy(tool_input: dict[str, object]) -> str:
    time.sleep(2)
    if "branch" not in tool_input:
        raise ValueError("branch is required")
    return "Deployed to staging."
```

**Ines:** It sleeps for 2 seconds. It can be done before the agent has written the draft.

**Tomas:** So the threading is fine, and the fake deploy is just quick. How do I see the case we actually care about, where the note shows up during a slow deploy?

**Ines:** Make it slow. Put 60 in place of 2 in the `time.sleep` call, which leaves the draft time to arrive ahead of the result.

**Tomas:** And then run it again as it is?

**Ines:** Run it with a new session. Create one with async tools turned on, and paste its `sesn_` ID into the program in place of the old one.